Loss of contact with a customer-managed encryption key (CMEK) affects Claude requests that store data under that key. An outage of the customer's key management service (KMS) is one possible cause. Those requests might still succeed for up to 1 hour after Anthropic stops being able to reach the key. They then fail until Anthropic can reach it again. On Claude Enterprise, the affected requests include messages in chat and in voice mode.